**The `MAX = 130_000` example in `build-mcp-app`**

`MAX` is set to `130_000` in the TypeScript example from the payload-budgeting reference of Anthropic's `build-mcp-app` skill (mcp-server-dev plugin), which keeps an MCP tool result under host caps. If the serialized rows exceed `MAX`, each row is reduced to the columns returned by `referencedFields(spec)`. If the result is still too long, the first row's JSON length serves as a per-row estimate and the array is sliced to `Math.floor(MAX / per)` rows.

```ts
const MAX = 130_000;
let out = rows;
if (JSON.stringify(out).length > MAX) {
  const keep = referencedFields(spec); // field: + datum.X refs
  out = rows.map((r) => pick(r, keep));
  if (JSON.stringify(out).length > MAX) {
    const per = JSON.stringify(out[0] ?? {}).length || 1;
    out = out.slice(0, Math.floor(MAX / per));
  }
}
```